**Which credential the preserved-thinking probe uses**

A developer who has both an API key and an auth token configured will find that only the token reaches `/v1/messages` when running the preserved-thinking probe, `drop_block_probe.py`. This Python script replays thinking blocks against the Claude API to see whether edits to history invalidate them on models like Claude Opus 5.5. Bearer authentication comes from the variable `ANTHROPIC_AUTH_TOKEN`. To authenticate with the `x-api-key` header instead, set `ANTHROPIC_API_KEY` and leave the token variable unset.